A team that created its Claude API keys in June 2026 saw no change to those keys when Anthropic shipped a new key-lifetime option on July 8, 2026, because earlier keys were left as they were. The option applied to keys made from then on. While creating an API key or an Admin API key in the Claude Console, the creator could pick a preset, enter a custom duration, or select **Never**. This creation-time choice is the key expiration feature.